The cost profile and plan is the first deliverable of a Claude API cost-optimization pass (`/claude-api cost-optimize`). It holds the starting assumptions (scope, quality bar and baseline), the token profile, and the chosen levers, meaning the individual cost-cutting techniques, each with the measured expectation it carries. It also lists the levers that were deliberately skipped and gives the reason for each, including any dropped because of platform availability. Recording those reasons keeps the next person from re-litigating the same decisions.